**`io.modelcontextprotocol/serverInfo`**

`io.modelcontextprotocol/serverInfo` is the key under which a Model Context Protocol (MCP) server identifies itself in an example `tools/call` result for version 2026-07-28. It sits in the result's `_meta`, which appears alongside `resultType`, `content` and `structuredContent`, and it holds a name and a version.

```json
{
  "jsonrpc": "2.0",
  "id": 1,
  "result": {
    "resultType": "complete",
    "content": [
      {
        "type": "text",
        "text": "{\"flights\":[{\"flightNumber\":\"EX101\",\"priceUsd\":640}]}"
      }
    ],
    "structuredContent": {
      "flights": [{ "flightNumber": "EX101", "priceUsd": 640 }]
    },
    "_meta": {
      "io.modelcontextprotocol/serverInfo": {
        "name": "travel-server",
        "version": "1.0.0"
      }
    }
  }
}
```